**Briefing: the Auth0 plugin in the Claude plugin marketplace**

The Claude plugin marketplace carries a plugin named Auth0, listed at claude.com/marketplace/plugins/auth0. Its one-line description reads: "Essential Auth0 skills including quickstarts, migration from other providers, and Multi-Factor Authentication (MFA)." Those three named areas cover getting started with Auth0, moving to Auth0 from a different provider, and MFA, a sign-in method that asks a user for more than one proof of identity.

The listing states the plugin's purpose as adding authentication, the process of confirming who a user is, to any app with Auth0. It describes the work in three parts.

1. **Detection.** The plugin detects which framework the app uses.
2. **Scaffolding.** It scaffolds, meaning it generates the starting structure for, the right Auth0 SDK integration. An SDK, or software development kit, is the library through which an app's code works with a service.
3. **Guidance.** It guides the developer through four topics: login, logout, sessions, and protected routes. A session keeps a user signed in from one request to the next, and a protected route is a part of an app that only signed-in users can reach.

The listing adds that this guidance uses current SDK patterns. All of these capabilities are claims made by the plugin's marketplace listing, which showed 4,680 installs.